"Highest intelligence across most tasks" was one of two descriptions that Anthropic attached to a model it released on September 29, 2025. The other ranked it as Anthropic's best model, at the time, for coding and for complex agents. The model carrying both descriptions on that release date was Claude Sonnet 4.5.